A quality manager, a buyer or an estimator should not have to read 150 lines of field names to find out what happened. That is why raw YAML or JSON blocks are kept out of replies in the Claude for Manufacturing plugin unless the person requests one ("show me the YAML"). The rule in `shared/replies.md` covers contract payloads such as downtime records and geometry estimates, register rows, pulse day records, supplier bid records, selection records and sourcing-event rows. These handoffs to another skill or a store are called records.